Not everyone wants generated scaffolding. An engineer at an office supplies distributor prefers to write the integration for a store-operations assistant personally, line by line, while still starting from a working design.

Claude for commerce, the open-source blueprint for shopping and merchant agents, can be adapted by hand as an alternative to its Claude Code plugin. The work has three parts:

1. Implement the backend interface over the company's own services. The shopping agent and the merchant agent each have one; this engineer needs the merchant interface, which reaches analytics, catalog, inventory, pricing and campaign systems.
2. Use the configuration flags to switch off any system the company lacks, so its tools and prompt lines drop out.
3. Set the brand name, assistant name and voice.

The engineer forks the repository to begin, since the blueprint is a reference implementation and not a supported product or hosted service.